**Q: If an admin quietly disables the Compliance API in Claude Console, would we ever know? I assume nothing gets logged once it's off.**

You would know. Turning the Compliance API off in Claude Console, or back on, produces an `org_compliance_api_settings_updated` activity in the Activity Feed, the Compliance API's record of organization events. That entry shows who changed the setting and when. Your assumption holds for other activity, which isn't recorded while the Compliance API is off, but this settings change is an exception: the disable itself is logged. Access Transparency events are a second exception and are also recorded during the off period. To audit the toggle, look for `org_compliance_api_settings_updated` in the feed.